Understanding comes before changes in one way of asking Claude about an inherited model. The user first has Claude read the existing Legend tab and cell comments, then asks how the tabs link together, what particular formulas are doing, and what important logic was never documented. Only then does the user request visuals, explanatory comments on complex formulas, and an extension in the original author's style. This is the order of the example prompt in the Claude Academy use case "Understand and extend an inherited spreadsheet."